A ticket sits in the backlog of a ferry-timetable app: "add another identity rule for the nightly certificate job." The developer who filed it assumed that a scheduled job under its own Kubernetes identity would need to log in to Anthropic as well.

The ticket can be closed. In the Anthropic Helm chart for MCP tunnels on Claude Platform (research preview), a programmatic-access install includes a daily CronJob that renews the server certificate. That CronJob does have a separate ServiceAccount, named from the Helm `fullname` just as the setup component's account is.

The renewal happens locally, though, and the job never calls the Tunnels API. All it requires is Kubernetes RBAC, which the chart grants. The Workload Identity Federation rule therefore does not have to cover the CronJob's ServiceAccount. Its subject stays the setup account, `mcp-tunnel-setup` for release `mcp-tunnel`.